The Zoom REST API typically returns three items when a meeting is created through it, according to the REST API skill in the Zoom plugin for Claude, a partner-built plugin in Anthropic's knowledge-work-plugins repository:

- `join_url`, a link for participants
- `start_url`, a link for the host
- `id`, the meeting number, which identifies the meeting

The skill describes these as what a developer "typically" gets from meeting creation.